A toy retailer's team has two requests for its chat assistant. The designers want it to show a custom display component, and the account team has built a page where customers view and remove what the assistant remembers.

`ShoppingAgent` in Anthropic's commerce-agents repository has a hook for each. For the component, `extra_presentation_tools` appends a deployment's `PresentationExtension`s to the tool array, so the team's extension joins the tools that the agent already has.

For the account page, `agent.memory` is the deployment's `MemoryRuntime`. A host application that has its own memory routes reads and deletes through its store:

```python
agent.memory.store
```

The developers pass their `PresentationExtension` through `extra_presentation_tools` and connect the account page's read and delete routes to `agent.memory.store`.